**Q: I'm cautious about this codebase and want to sign off on every edit before it lands. Which setting in the Claude desktop app does that, and what will I see?**

Use the **Manual** permission mode. The permission mode sets whether Claude Code waits for your approval, and the **Code** tab shows it in the row under the prompt box. In Manual mode, Claude proposes each change and applies it only after you approve. You'll see three things:

1. A diff showing exactly what will change
2. Buttons to approve or decline each change
3. Real-time updates as Claude works through your request

By contrast, in Auto or Accept edits mode, Claude applies its file changes first and you review them afterward in the diff view.